Adobe for Claude is Adobe's plugin in the Claude marketplace, where it carries the tagline "Design, combine, and edit with Adobe pro tools". It brings creativity and productivity capabilities from a range of Adobe products directly into a Claude conversation. The products named in its listing are Acrobat, Photoshop, Lightroom, Illustrator, Firefly, Premiere, Adobe Express, InDesign, and Stock.